# Choosing how Claude Desktop authenticates to a bootstrap server

A bootstrap server is the HTTPS endpoint you host to hand each Claude Desktop user a JSON configuration. Which keys you put on the device determines how the app proves itself to that server.

**You want browser sign-in at your OpenID Connect identity provider.** Set `bootstrapOidc`, an object available since version 1.10628.0. The user signs in through a browser, and the token goes to your server as Bearer.

**You want sign-in handled by the bootstrap server.** Leave `bootstrapOidc` unset. The bootstrap sign-in then uses a device code on the server's own origin.

**You want no per-user sign-in for the fetch.** Set `bootstrapHeaders`, an object of name → value pairs available since version 1.32885.1, and leave `bootstrapOidc` unset. The app attaches these HTTP headers to every bootstrap config fetch and regards them as sufficient authentication. Prefer them to embedding `user:pass@` in the URL. Diagnostics and telemetry show the header values masked. `bootstrapHeadersHelper`, from the same version, is the absolute path to an executable that prints a JSON object of such headers, and its output wins over the static ones.

Check one side effect before choosing headers. A plugin marketplace hosted on the bootstrap server's own origin also receives the headers from `bootstrapHeaders` and `bootstrapHeadersHelper`, if its entry in `allowedPluginMarketplaces` sets `credentialKind: "inferenceCredential"`.

The server cannot make this choice through its response. `bootstrapOidc` and `bootstrapHeaders`, like `bootstrapUrl` and `bootstrapEnabled`, are accepted only from an MDM profile or the local configuration file, and Claude Desktop ignores them in a bootstrap response.